# Worked example: proving that a new MCP tunnel carries a tool call

An engineer has deployed a Claude Enterprise MCP tunnel to Kubernetes with Helm, in the `mcp-tunnel` namespace. One MCP server sits behind it on the route `docs` and serves the path `/mcp`. Joining the route name, the tunnel domain from the tunnel's page and the path gives the URL of the server's single custom connector, `https://docs.abc123.tunnel.anthropic.com/mcp`. An Owner has already added it.

**Step 1: make a real call.** A colleague in the organization locates the connector in her claude.ai connector settings and clicks **Connect** to sign in. She then asks Claude to use one of the connector's tools.

**Step 2: read the proxy log.** The stack's proxy, `mcp-proxy`, logs `request completed` lines. The engineer runs this command within 2 minutes of the call, which matches the `--since=2m` window:

```bash
kubectl -n mcp-tunnel logs -l app.kubernetes.io/component=gateway \
  -c mcp-proxy --prefix --tail=-1 --since=2m | grep "request completed"
```

**Step 3: pick the right line.** The relevant entries carry the connector's hostname, `docs.abc123.tunnel.anthropic.com`, in `request_host`. The `status` field holds the response from the MCP server.

Suppose the output has two such lines. The earlier one shows `401` and dates from before the colleague signed in, which is normal. The later one shows `200` at the time of the tool call, so the tunnel works. A `202` at that moment would lead to the same conclusion.

Had the call produced no line at all, or a different status, the engineer would move on to finding where the request failed.